Twenty years of family-history research live in a genealogy hobbyist's text files, and the desktop app he is building lets Claude standardize the date formats. A trial run changed a line he wanted left alone, and he had no earlier copy to restore.

His app applies edits requested through the Claude API's text editor tool, named `str_replace_based_edit_tool`. Since the application performs each change on the local filesystem, it should create a backup before making changes, and it should always do so before allowing edits to important files like these.

A good place for that logic is the set of helper functions that read, write and modify files, which are the first thing to build when implementing the tool. With backup functionality there, a `str_replace` or `insert` command saves a copy of the file first, and the app can recover from a mistake by restoring it.